On Google Cloud, whether a session can have its history compacted through Managed Agents depends on who manages the Claude offering. The Google-managed one, like both Microsoft Foundry variants (hosted on Anthropic and hosted on Azure), lists threshold compaction, Claude's automatic context summarization, solely for the Messages API in beta. The Google Cloud offering that adds Managed Agents, in beta, beside the Messages API is Claude Models on Google Cloud (Anthropic managed).